The feature-risk-assessment skill in Anthropic's `product-legal` plugin defines a privacy handoff and a vendor handoff. If the feature involves new data collection or processing, it runs `/privacy-legal:pia-generation [feature]` to produce a privacy impact assessment (PIA). The risk part of the feature risk assessment (FRA) will likely overlap with the PIA's, so the skill flags the overlap to avoid duplicated work, although both documents need to exist. If the feature uses a new AI vendor, it runs `/ai-governance-legal:vendor-ai-review [vendor agreement]`, unless that review already happened during the launch review.